**Where a short note to Claude fits beside tool output**

An application that wants to say something while returning tool output to the Claude API has exactly one place to say it: after the last result. When the assistant turn called client tools only (tools your code executes), this layout is accepted:

```json
{
  "role": "user",
  "content": [
    { "type": "tool_result", "tool_use_id": "toolu_01" },
    { "type": "text", "text": "What should I do next?" }
  ]
}
```

Put a preface like "Here are the results:" at the front instead and the request fails with a 400 error, since all `tool_result` blocks have to come before any `text` block.